The Chrome integration for Claude Code automates browser tasks. It controls your browser using your logged-in sessions, so Claude works on sites where you are already signed in. Typical uses are testing web apps, filling in forms, and automating sites that have no API. It is one of the integrations that let Claude work with services outside your codebase.